An `mcp_oauth` credential stores OAuth 2.0 tokens for an MCP server in a Claude Managed Agents (beta) vault. Supplying a `refresh` block makes Anthropic refresh the access token on the developer's behalf once it expires. In Python, with `vault` created earlier:

```python
credential = client.beta.vaults.credentials.create(
    vault_id=vault.id,
    display_name="Alice's Slack",
    auth={
        "type": "mcp_oauth",
        "mcp_server_url": "https://mcp.slack.com/mcp",
        "access_token": "xoxp-...",
        "expires_at": "2099-12-31T23:59:59Z",
        "refresh": {
            "token_endpoint": "https://slack.com/api/oauth.v2.user.access",
            "client_id": "1234567890.0987654321",
            "scope": "channels:read chat:write",
            "refresh_token": "xoxe-1-...",
            "token_endpoint_auth": {
                "type": "client_secret_post",
                "client_secret": "abc123...",
            },
        },
    },
)
```

Once the credential exists, `token_endpoint` cannot be changed.